# Worked example: testing a k12-teacher-skills skill and reporting a bug

Suppose a developer wants to try `k12-check-for-understanding`, one of four skills in the GitHub repository anthropics/k12-teacher-skills. According to the repository's README, this skill builds a 1–3 item formative check for a math standard, with distractors drawn from documented misconceptions and a teacher guide routing each response to a next step.

She starts with the repository's CONTRIBUTING.md, where the entry for prerequisites reads "None." Cloning the repository is the whole of the development setup, so she runs:

```
git clone https://github.com/anthropics/k12-teacher-skills
```

To test the skill, she loads it into Claude, which is the method that CONTRIBUTING.md gives for testing a skill. The same method covers edits: had she modified the skill, she would load her changed version into Claude to test it.

Imagine that the result does not match the README's description. Issues in this repository are reported by opening an issue on GitHub, and the contribution guide names what a bug report should include. She organizes hers around those items:

- **Steps to reproduce:** what she did, in order, so that the problem can be triggered again.
- **Expected behavior:** the outcome that the README led her to anticipate.
- **Actual behavior:** the outcome that she got instead.
- **Environment details:** a description of the setup in which she ran the skill.
- **Relevant logs or error messages:** any output that bears on the problem.

With those five items filled in, she submits the GitHub issue.